Picture three documents headed for Claude. A whitepaper published on a public website can simply be referenced by its URL. An invoice saved on a laptop has no web address, so it is sent as base64-encoded data. A long product manual that will be queried many times a day would enlarge every request payload, so it is better uploaded once and referenced by identifier. That last approach is the Files API with a `file_id` source. Each option applies only where the platform supports that kind of source.